Before a holiday weekend, Marta, a site reliability engineer, wants to confirm that her automated fixer's stored Sentry login still works without waiting for a real error.

In the Sentry autofix quickstart (anthropics/claude-quickstarts), the login is a credential in an Anthropic vault, and the `ant` CLI can check it at any time. The vault ID is in `claude-lock.json` under `./agents/issue-fixer/vault.yaml`. The first command finds the credential ID and the second validates it:

```bash
ant beta:vaults:credentials list --vault-id <vault-id>
ant beta:vaults:credentials mcp-oauth-validate \
  --vault-id <vault-id> --credential-id <credential-id>
```

The status is `valid`, `invalid` or `unknown`, reported with the failing refresh or MCP step. Marta saw this probe once already: `sentry-login` runs the same one right after it stores the credential and prints `credential: validation status <status>`.